`claude mcp add` is the command that adds an MCP (Model Context Protocol) server to Claude Code. It takes two arguments. The first is the server name, which can be anything you want. The second is the command that starts the MCP server. In the following example the name is `documents` and the start command is `uv run main.py`:

```bash
claude mcp add documents uv run main.py
```